Every few weeks, someone on a theater's box-office chatbot team adds a new call to Claude in Python, forgets to say which workspace it targets, and gets a 400 error. All of the calls go to the same workspace, using a key scoped to the organization.

That kind of Developer API key needs the `anthropic-workspace-id` header on each Claude API request. The Claude Python SDK lets the team set it once, when the client is built, through `default_headers`:

```python
workspace_client = Anthropic(
    default_headers={"anthropic-workspace-id": "wrkspc_01AbCdEfGhJkLmNpQrStUvWx"},
)
```

Each request made from `workspace_client` now carries the header, so new calls need no per-call `extra_headers` argument. The team substitutes its own workspace ID. Admin API requests refuse this header, so it has to stay off them.